**Bedrock API setup for Claude**

The Bedrock API is a route to Claude with its own setup. As recorded in the evaluation of the Claude Cookbook's Retrieval Augmented Generation (RAG) guide, published July 2, 2024, it requires configuring the AWS CLI (the AWS command line tool) and installing a Bedrock SDK. Anthropic's direct API is set up differently, with an Anthropic account and an API key. The two are distinct authentication and setup processes, and the steps for one do not describe the other.